Fetch a ZIP archive that the Claude API estimates is too big for the context window left, and the web fetch tool can return an error; this check covers content other than text, HTML, or PDF and skips fetches from dynamic filtering (code that filters content before it reaches context). Fetch a PDF that would put the request over the PDF page or size limits, and the same error results. Removing earlier PDFs and images from the conversation can let the PDF fetch succeed. The shared code is `content_too_large`.